A sheet-music practice coach reaches Claude through a platform other than Claude Platform. A conservatory that licenses the product wants to keep storage in its own bucket, and a teammate forwards the developer a set of steps mentioning a Data retention page and a **Connect storage** action.

Those steps belong to Enterprise Frontier Safeguards (EFS), which lets a customer hold their own Amazon S3 or Google Cloud Storage bucket and key. Their first prerequisite is the platform itself: the steps are written for Claude Platform. A developer on any other platform starts from the EFS availability information instead of working through them.

If the product did run on Claude Platform, the developer would move on to the remaining prerequisites: an approved user profile for the conservatory, checked access to EFS, the Organization Admin role, and the bucket details.